Pricing only the final decision call would understate what a multi-model agent spends, since the subagents that gather facts make their own Claude API requests. In the Claude Cookbook's "Cost Optimization on the Claude API" (August 9, 2026), the Python code keeps running totals across five Haiku subagents (`cost += c`, `turns += n`) and finishes with `cost + usage_cost(r.usage, SONNET)` and `turns + 1` for the single Sonnet call, where `usage_cost` is a notebook helper that prices a response's usage. That all-calls total is what the guide reports as the decomposed agent's cost per task.